**Keeping Zoom development and production apart**

Anthropic's knowledge-work-plugins repository on GitHub has a partner-built folder, and inside it is the Zoom plugin, a Claude plugin for planning, building and debugging Zoom integrations. One of its guides, "Testing & Development Environment", surveys four things Zoom provides for development work: app credentials kept separate from production, test accounts, tools for testing webhooks locally, and SDK sandbox modes. Two of the plugin's skills are named as needed for this work. The general skill covers app configuration, and the webhooks skill covers webhook testing.

Separation is the guide's first rule. A developer should always register two apps in Zoom Marketplace rather than one. The development app exists for testing and debugging, while the production app serves live users, and each carries its own Client ID and Secret. The guide's sample names are "MyApp - Development" and "MyApp - Production".

Environment variables then decide which of the two apps the code uses. Two files hold the same three variable names with different values, shown here as placeholders:

```javascript
// .env.development
ZOOM_CLIENT_ID=dev_client_id_here
ZOOM_CLIENT_SECRET=dev_secret_here
ZOOM_ACCOUNT_ID=dev_account_id

// .env.production
ZOOM_CLIENT_ID=prod_client_id_here
ZOOM_CLIENT_SECRET=prod_secret_here
ZOOM_ACCOUNT_ID=prod_account_id
```

Early development also needs a Zoom account to test against, and the simplest choice in the guide is the developer's own. Test meetings are created by hand in that account. The tier matters, according to the guide: a free account is enough for basic API testing, but SDK testing calls for a Pro account.